On a lab workstation with an older Claude Code install, a bioinformatics student named Lucía decides halfway through a session that she wants a helper agent for her analysis scripts. The project has no `.claude/agents/` folder, so she creates it and saves a markdown definition inside. Minutes pass and the agent never shows up.

The version explains it. Claude Code normally watches `~/.claude/agents/` and `.claude/agents/` and picks up new or edited files for filesystem-based subagents (agents defined as markdown files) within a few seconds. Before Claude Code v2.1.329, however, a session had to be restarted when the `agents` directory itself was created mid-session.

Lucía should check which version she runs and, if it is older than v2.1.329, restart the session. If the definition is still missing afterward, other causes include invalid YAML frontmatter and a `name` that an existing agent already uses.